Who operates a cloud platform determines how Claude usage on it is billed. Where Anthropic runs the platform, charges go through a marketplace; this group consists of Claude Platform on AWS, Claude in Microsoft Foundry and Claude Models on Google Cloud (Anthropic managed). Where a partner runs it, the cloud provider invoices the customer and publishes the official rates on its own pricing page. That second, partner-operated group is Claude Models on Google Cloud (Google managed) and Amazon Bedrock.